Briefings are handled by two skills, monday-brief and business-pulse. Day-to-day operations and hiring get five, namely restock, inventory-planner, inbox-manager, job-post-builder and hiring-screener. Customer and proposal work gets four: proposal-builder, grant-rfp-writer, contract-review and ticket-deflector. These are the Briefings, Operations & hiring and Customers & proposals groups that Anthropic built into the Small Business plugin for Claude.